Will every case in a Claude eval fit inside the limits it has been given? Answering that takes two measurements: how long the biggest prompt is, and how long a correct answer could plausibly get. Both are set against the configured context window and the `max_tokens` value. The effort is worthwhile because a clipped response resembles one that the model ended on its own. This harness check is the confirmation that token and context limits won't clip any case.